**Organization rate limits versus workspace rate limits in Rust**

Rate limits appear at two levels in the Anthropic Rust SDK, and only the workspace level has a method for changing them. For a workspace, both `list` and `update` are available on `client.organization().workspaces().rate_limits()`. For the organization as a whole, listing is the only operation: a `GET /v1/organizations/rate_limits` request that produces a `Page<OrganizationRateLimit>`. That request is made by passing `RateLimitListParams` to `list` on `client.organization().rate_limits()` and awaiting the call.

```rust
// Organization level: list only (org_params: RateLimitListParams)
client.organization().rate_limits().list(org_params).await;

// Workspace level: list and update (ws_params: RateLimitUpdateParams)
client.organization().workspaces().rate_limits().update(ws_params).await;
```